**Q: Our Xero financial year doesn't end in December. Am I right that this affects how the tax-season-organizer skill reads "year to date"?**

You are right. The Connector Query Guide for this skill, part of Anthropic's small-business plugin, says the Xero quarterly path was built for a US organisation on a calendar year. A non-calendar year end changes which months "YTD" (year to date) covers. Xero's `get_organisation_financial_year` tool returns the year end, which shows whether a business falls outside the calendar-year case. When it does, the skill tells Claude to resolve the dates once and say which basis the estimate is on. As with the other Xero quarterly tools, the guide says to confirm the tool name before the first live run.